# Matching each kind of traffic to its control

An agent on Claude Managed Agents (beta) produces three kinds of outbound traffic: requests from code in the sandbox, connections to MCP servers, and calls made by the web tools, web search and web fetch. A control that governs one kind often has no effect on another.

In a cloud environment with `limited` networking, three settings exist, and each is defined by what it opens to sandbox code. `allowed_hosts` opens the listed hosts for any request, with Go's module services as the exception. `allow_package_managers` opens the package manager hosts. `allow_mcp_servers` opens none, since Managed Agents reaches MCP servers from Anthropic's servers. The last two settings also leave the web tools untouched: switching either one on gives web search and web fetch no additional hosts.

A self-hosted sandbox replaces those settings with your own firewall, which limits the sandbox's traffic but not the other two kinds. The web tools run on Anthropic's servers even for a self-hosted agent, so they are limited with their domain lists, the `allowed_domains` field on each tool. MCP servers that the agent declares are outside the firewall's control as well and need a manual review, together with any servers that your application sets for a session.

As an illustration, take a self-hosted research agent behind a firewall that blocks everything except one internal host. That firewall places no restriction on which sites `web_fetch` reads or on which MCP servers the agent uses. The team still has to write the domain lists and inspect the MCP servers.